The `agent_with_overrides` form is one way to fill in the `agent` field of a session in Claude Managed Agents (beta). Ordinarily the model, system prompt and tools come from the agent object, where they are set. This form lets a session override them, and the override applies to that session only. It does not remove the requirement for an agent that already exists, created in Java with `client.beta().agents().create()`.